An integration that fetches chats without trouble but gets a 403 `permission_error` when it tries to delete one is probably missing a second scope, or permission. The Claude Compliance API keeps reading and deleting apart so that an audit key meant only for reading cannot delete content. The message is `Missing required scopes. Got: ['read:compliance_user_data'] Needed: ['delete:compliance_user_data']`, and it also applies to files, projects and code artifacts. Create another Compliance Access Key and select `delete:compliance_user_data` for it.